**Import lines for mounting a repo and for rotating its token**

Java code that both mounts a GitHub repository on a Claude Managed Agents session (beta) and later changes the repository's token imports from two different packages. Token rotation needs `ResourceUpdateParams`, found one level deeper in `com.anthropic.models.beta.sessions.resources`:

```java
import com.anthropic.models.beta.sessions.resources.ResourceUpdateParams;
```

Mounting needs the repository description class. Although its name contains "Resource", it does not share that package. `BetaManagedAgentsGitHubRepositoryResourceParams` sits directly in `com.anthropic.models.beta.sessions`:

```java
import com.anthropic.models.beta.sessions.BetaManagedAgentsGitHubRepositoryResourceParams;
```